**`security unlock-keychain` in Claude Code error hints**

`security unlock-keychain` is the command that Claude Code began suggesting on macOS in version 2.0.30, released on October 30, 2025. The hint was added for one situation: a user encounters API key errors on macOS while the keychain is locked. The suggested command is:

```
security unlock-keychain
```